Negotiations with a transcription vendor resume tomorrow, and contracts attorney Oskar needs something he can act on, including a plan for when the other side refuses changes. The vendor-ai-review skill in Anthropic's ai-governance-legal plugin, found in the claude-for-legal repository, defines its output in four parts. It opens with a bottom line, followed by the term-by-term review of the vendor's AI provisions. Recommended redlines, meaning proposed edits to the contract language, come third. The last part is routing for the case where the vendor won't move. Oskar can take the redlines into the call and turn to the routing if the vendor holds firm. The plugin's README describes every output as a draft for attorney review, so he remains the one who verifies and decides.